`/turf:up` is one of the commands included in the Turf plugin, an OpenTofu-based infrastructure-as-code tool for Claude Code that is listed in the Claude marketplace. The command uses Turf to deploy or update the infrastructure in a configuration directory. It runs only when the user types it:

```
/turf:up
```